Questions about totals, rates, trends and breakdowns, along with follow-ups, go to one skill in the Analytics Agent plugin that Atlan lists in the Claude marketplace. Answers come either from a setup stored on the user's machine or from metrics and saved queries held in Atlan Trident. Setup work is outside its scope. That skill is `analytics-ask`.